**One TypeScript service, several generations of Claude models**

*Our router sends requests to a mix of new and old Claude models. Can I share a single `thinking` config across all of them?*

No, the Claude API has two shapes for the `thinking` parameter, and the model decides which one applies. Claude Fable, Mythos 5/5.1/5.2, Opus 4.6 and later, and Sonnet 4.6 and later use the adaptive form:

```typescript
thinking: { type: "adaptive" }
```

Models older than those use the enabled form, with a number of tokens in place of `N`:

```typescript
thinking: { type: "enabled", budget_tokens: N }
```

Have the router pick the object by model. Sending the older form everywhere will break: Claude Opus 5.6, Claude Sonnet 5.6 and Claude Opus 5.5 accept only adaptive and answer `budget_tokens` with a 400 error.